My company is on Claude's Enterprise plan, so I figure we're exactly who linked billing is for. Can we link that plan to a partner's product?

An Enterprise subscription doesn't qualify. Linked billing, the beta option in which Anthropic bills you directly for the Claude usage inside a partner's product, requires a Claude Platform organization that is billed directly by Anthropic. Claude subscription plans can't use it, and that exclusion covers Pro, Max, Ultra, Team, and Enterprise. Organizations billed through a cloud provider are excluded too. The thing to check is whether your company has a Claude Platform organization whose bills come straight from Anthropic.